# Worked example: pricing one agent task on three Claude models

A latency experiment on the Claude API should report dollars next to seconds. The Claude Cookbook's latency optimization notebook prices a call, or a whole task, from four token counts. These are its list prices in dollars per million tokens as of October 16, 2026:

| Model | Input | Cache write | Cache read | Output |
|---|---|---|---|---|
| Claude Opus 5.5 | 4.00 | 5.00 | 0.20 | 20.00 |
| Claude Sonnet 5.5 | 2.00 | 2.50 | 0.10 | 10.00 |
| Claude Haiku 5.5 | 0.10 | 0.125 | 0.01 | 0.50 |

The method has four steps: multiply each count by its rate, add the four products, divide by 1,000,000, and double the figure if the request used fast mode.

Take a hypothetical task with 10,000 input tokens, 20,000 cache-write tokens, 100,000 cache-read tokens and 3,000 output tokens. The counts are held fixed across models only to compare rates.

**Opus 5.5:** (10,000 × 4.00 + 20,000 × 5.00 + 100,000 × 0.20 + 3,000 × 20.00) ÷ 1,000,000 = 0.04 + 0.10 + 0.02 + 0.06 = **$0.22**

**Sonnet 5.5:** 0.02 + 0.05 + 0.01 + 0.03 = **$0.11**

**Haiku 5.5:** 0.001 + 0.0025 + 0.001 + 0.0015 = **$0.006**

Now rerun the Opus 5.5 task in fast mode, a beta that speeds up output and that, among these three models, is available on Opus 5.5 alone. Under the October 16, 2026 list prices, fast mode applies a factor of 2.0 to all four rates, cache writes and cache reads included. Because the factor is uniform, it can be applied once to the sum: $0.22 × 2.0 = **$0.44**. Doubling only the output line would give $0.28 and understate the bill by $0.16.